**Worked example: turning scattered activity into one digest group**

The `digest` skill in Anthropic's Enterprise Search plugin (repository anthropics/knowledge-work-plugins) gives Claude instructions for summarizing recent activity from a user's connected tools. This example follows three of those instructions. Names that begin with `~~`, such as `~~chat` and `~~email`, are the plugin's placeholders for connected tools.

*Step 1: decode the references.* Gathered messages contain people's names and project references. If the user has a memory system (CLAUDE.md), the skill tells Claude to consult it to work out who and what those references mean. The instruction applies only when such a memory system exists.

*Step 2: collect activity under its project.* Claude is told to arrange the digest by topic or project, not by the tool that held each item, on the reasoning that users care about what happened and not where it happened. The skill illustrates this with the following group:

```
## Project Aurora
- ~~chat: Design review thread concluded — team chose Option B (#design, Tuesday)
- ~~email: Sarah sent updated spec incorporating feedback (Wednesday)
- ~~cloud storage: "Aurora API Spec v3" updated by Sarah (Wednesday)
- ~~project tracker: 3 tasks moved to In Progress, 2 completed
```

Four tools contribute here, yet everything sits under one heading, and each line still names its tool.

*Step 3: remove repeats.* Suppose the choice of Option B had been announced in the chat thread and then announced again by email. The skill's rule is to deduplicate cross-source activity, so the same decision in `~~chat` and email counts as one entry rather than two.